**Q: Our chats include images passed by URL. Can a local diff of request bodies tell me whether Claude's preserved thinking breaks on them?**

Not reliably. A client-side prefix diff compares consecutive requests as you captured them, so it cannot see the media bytes behind a URL. It is equally blind to an edit in any part of the request that the capture left out. It can err the other way too, flagging a change that the Claude API tolerates. The API's response suffers from neither problem, which makes it the only ground truth for whether an edit invalidated earlier thinking blocks. Use the diff to find candidates, then measure on a test slice with the beta header `thinking-binding-controls-2026-08-01` and `prefix_mismatch_behavior` set to `"drop_block"`.